To be sure it uses the best tool for each task, a company running AI features across its platform needs some way to judge new vendors and new model versions. GitLab, which follows a multi-model approach on its DevSecOps platform and uses Claude within it, met this need by creating a model evaluation team, as reported in Anthropic's customer story about GitLab.